Claude's legacy memory experience is the older version of memory from chats, still used by a small number of Team and Enterprise organizations. You are on it if you see **Memory** in **Settings > Capabilities**, or a **Generate memory from chat history** setting in the updated Settings layout. Legacy users can bring their memory over from other AI providers with Claude's built-in import flow, on the web and Claude Desktop. Imports are experimental, and Claude may not always successfully incorporate what is imported.